Describing the steps in ordinary words is enough to have Claude visit a page, click, type, and report what it finds. For instance, this can be entered at the Claude Code prompt:

```text
Go to code.claude.com/docs, click on the search box,
type "hooks", and tell me what results appear
```

The task begins in a new tab that Claude opens, once you've approved any permission request. Prompts like this work in a session connected to the Claude in Chrome extension, which `claude --chrome` starts.